**I'm new to this and keep reading that the Claude API's service account calls need some kind of admin token. Where does that token actually come from?**

The credential is an OAuth access token with the `org:admin` scope, and there are two ways to get one for the Claude API's Service Accounts endpoints. The first is to log in from the command line and request that scope:

```
ant auth login --scope org:admin
```

The second is a workload identity federation (WIF) rule; Anthropic's API reference points to "Manage WIF with the Admin API" for more detail. A token from either route satisfies the requirement for the endpoints under `/v1/organizations/service_accounts`. An Admin API key is not a third option, because these endpoints do not accept Admin API keys.